**Q: I'm new to this, so sorry if it's basic! With Zapier for Customer Support, do I have to ask Claude every single time a ticket arrives, or can it just run by itself?**

Either way is possible. The plugin, listed in the Claude marketplace, works through Zapier and has two modes of use. You can run it once from a chat, which is a single request that you start yourself. You can also set it up as an automation that runs for every new ticket, so you don't need to ask each time one comes in. The listing puts it this way: "Works through Zapier, once from a chat or as an automation for every new ticket."